**Briefing: the eDreams plugin for Claude**

eDreams is a travel search plugin listed in the Claude marketplace at claude.com/marketplace/plugins/edreams. Its listing carries the tagline "Find flights and hotels" and includes an "Add to Claude" link.

*The problem it addresses.* The listing opens with the line "Skip the hassle of comparing dozens of tabs." That line refers to the habit of opening many browser tabs to weigh travel options against one another. According to the listing, eDreams replaces this with a single place where a traveler can search and compare flights and hotels, and the means of doing so is a simple conversation.

*What the traveler supplies and receives.* The input that the listing describes is short: where the person wants to travel, and when. In return, the listing says, eDreams quickly shows the cheapest and best options, with the stated aim of helping the person decide faster. The words "quickly," "cheapest" and "best" are the listing's own description of the results.

*The tools.* A tool, in this context, is a named function that the plugin provides. The eDreams plugin lists two of them:

- `search_flights`
- `search_hotels`

Their names match the two halves of the tagline, one for flights and one for hotels. Both names begin with "search," which agrees with the listing's account of eDreams as a way to search for and compare travel options through conversation.